A skill in Claude in Chrome is a saved workflow that Claude can follow again later. To create one, ask Claude to save the workflow as a skill. On the next occasion, type "/" and select the skill, and Claude follows the same directions. This fits tasks done regularly, such as researching and comparing products. Users who still have the classic side panel save a shortcut instead. The extension is available on paid plans.